**Generic request method in the `anthropic` gem?**

*Need raw verb + path against the Claude API, from Ruby. Arguments?*

Use `anthropic.request` on an `Anthropic::Client`. This method of the Anthropic Ruby SDK sends requests to undocumented endpoints while keeping authentication, retries and similar benefits of the client. You give it the HTTP verb as `method:`, the endpoint as `path:`, and the rest of the request as `query:`, `headers:` and `body:`:

```ruby
anthropic = Anthropic::Client.new
response = anthropic.request(
  method: :post,
  path: '/undocumented/endpoint',
  query: {"dog": "woof"},
  headers: {"useful-header": "interesting-value"},
  body: {"hello": "world"}
)
```

The path and values shown here are placeholders for your own.